When one model's text is refused during a turn and a different model starts the refused text over, the developer pays for what each of the two models produced. That is the case to watch under the output rule of Resumable Messages, a beta feature of the Claude API. The rule itself is that a given piece of output is never counted a second time in `output_tokens`.